**`container` in a refusal retry that starts the turn again**

`container` is sent exactly as the turn's first request sent it when a Resumable Messages retry on another model starts the turn over. Resumable Messages is a Claude API beta. The restart occurs in two cases: `messages` has none of the turn's complete blocks, or no block completed before the refusal. The client discards any complete blocks from that turn. Server tools can run again, so expect that work may repeat.